Billing reports reached through Claude are one of the advertised uses of a marketplace plugin whose tool list contains `ar_ageing_report`, `ap_ageing_report`, `cash_forecast`, `collections_insights` and `accounting_export`. The plugin is BillingMart, and these five reporting tools are part of BillingMart's MCP server, which works on the connected user's BillingMart workspace.